**My team reads the HTML report from `claude plugin eval`, but our CI parses the JSON. Could those two disagree, since I assume the report is scored separately?**

The report isn't scored separately. When Claude Code's `claude plugin eval` command runs a plugin's test suite, it produces one set of result data and presents it in three forms: the summary table, the JSON result (`aggregate-result.json`), and the HTML report (`report.html`). All three render the same data, so pick the one that suits the reader. A person can open the report while a script parses the JSON. One thing to expect: passing `--json` makes the run quiet, so the progress lines and the summary table aren't printed for that run.